The GitHub organization of a ski resort's booking business is already connected to Claude, yet a developer can't be sure that the new lift-pass repository is eligible for Claude to use from Slack. Belonging to the right organization is only half of the requirement.

Claude reaches repositories through its GitHub App, which is installed in a connected GitHub organization. That installation determines which repositories the App reaches. A repository can go into a Claude Tag Bundle, the grant that gives Claude repository access wherever it is attached in Slack, only when it sits in a connected organization and the App reaches it there.

So the developer checks that the App's installation reaches the lift-pass repository. After that, he adds it to the Bundle's write access list or read-only list, either in claude.ai or through the Claude Tag API, a beta available to Claude Enterprise organizations only.